**One feature in my Claude app's eval hasn't budged, though everything I added for it reads as correct. The other scores look normal. What's going on?**

Suspect the grader. A feature that won't move no matter what content you add is the typical symptom of mid-run grader drift in an eval hill-climb, meaning the rubric is subtly wrong for that feature or its canonical answer has gone stale. Normal-looking scores elsewhere don't clear the grader, because drift does not appear as an implausible jump.

The threshold is three rounds. Once a failure bucket has resisted three rounds of correct-looking content, re-read its rubric before writing round four. Should you change the rubric, re-grade everything, quantify the shift and decide whether the earlier rounds still stand.